**Q: Free Claude gives you a fixed number of messages per day, right? What's the number?**

The free Claude plan has no single fixed number to quote, and its session limit isn't a daily one. The plan has a session-based usage limit that resets every five hours. The number of messages you can send varies based on demand, so you shouldn't count on getting the same amount each time. Anthropic may also impose other types of usage limits so that all users have fair access. Claude notifies you when you've reached your limit. If the free plan isn't enough, Anthropic has several paid subscriptions with additional usage, listed at claude.com/pricing.